An IT repair shop owner notices that many companies follow a first-name-dot-last-name pattern for staff email. She wonders whether she could fill every blank on her prospect list by guessing and then send to all of them at once.

Of all the failures described for the lead-finder skill in Anthropic's Small Business plugin, a fabricated email address is named as the most damaging. Sending to guessed addresses at volume gets the owner's sending domain flagged. That hurts her real customer email for months, and she would not connect the trouble to a prospect list from six weeks earlier.

The skill's gotchas file shows the failure as a single line, constructed from a naming pattern and presented as fact:

```
Contact: dana.whitfield@ridgelinepg.com
```

Its good version keeps the address but labels its confidence as inferred and not verified.